**The designer's stance in the frontend-design skill**

The frontend-design skill is an instruction file for Claude, kept at `plugins/frontend-design/skills/frontend-design/SKILL.md` in the GitHub repository anthropics/claude-plugins-official. Its front matter states the scope:

```
name: frontend-design
description: Guidance for distinctive, intentional visual design when building new UI or reshaping an existing one. Helps with aesthetic direction, typography, and making choices that don't read as templated defaults.
```

The instructions begin by assigning a role. Claude is to act as the design lead at a studio known for giving each client a visual identity that is not mistaken for anyone else's. The imagined client has already turned down proposals that felt cliché or templated. Claude is therefore asked for deliberate, opinionated decisions on palette, typography and layout that fit this particular brief, and to take aesthetic risk if it is justified.

Those decisions are meant to grow out of the subject. The skill locates distinctive choices in the subject's industry, subject matter, materials and vernacular, and notes that a toy for girls aged 8–11 will look very different from a dashboard for financial analysts. When a brief leaves the product or subject unnamed, Claude is told to identify it before designing and confirm with the client. The proposal can consist of one concrete subject, the audience and the design's primary job. Anything in memory about the client's preferences or context serves as a hint.

The same reasoning governs the hero, the first thing viewers of a web design see. It should open with the most characteristic thing in the subject's world, presented as a headline, an image, an animation, a live demo, an interactive moment or another fitting treatment. A big number with a small label, supporting stats and a gradient accent is described as the default, to be chosen only when it is truly the best option.